**Worked example: a developer outgrows Claude Max**

Tomas is an individual developer with a Claude Max subscription that he bought on the web. He spends much of his day in Claude Code, which Max includes for terminal-based coding workflows, so he needs no second subscription for it. His plan also comes with monthly credits for the Claude API, a benefit of the Max, Ultra and Team plans, and he has already claimed them.

Partway through a billing cycle, a large project uses up his weekly allowance. Tomas happens to have a limit reset, which a subscriber can use to bring the five-hour session limit or the weekly usage limits back to full. He uses it and carries on with the project.

The following week the workload is just as heavy, and he decides to upgrade from Max to Ultra in the middle of the cycle. The change affects his account in three ways:

| Item | What happens on the upgrade from Max to Ultra |
|---|---|
| Subscription charge | His account is charged on a prorated basis for the remainder of the current billing cycle. |
| API credits now | Because he has claimed monthly API credits, he receives prorated credits right away. |
| API credits later | He receives the higher amount in each billing cycle after that. |

"Prorated" here means scaled to the part of the cycle that is left. The credit adjustment applies to subscribers who, like Tomas, have claimed their monthly API credits.